**Bash granted, runs still refused**

Two different situations can block a `claude plugin eval` run in Claude Code even after Bash has been granted: shell grants refused on a managed machine, or shell grants needing a sandbox. Telling them apart depends on whether the error mentions a managed setting. If it does, the managed machine is the issue, and if it doesn't, the sandbox requirement is. The progress line printed for each run is truncated, so don't rely on it. Look for the whole message in the `error` field of the run when using `--json`, or in the `NOTES` column of the summary table.